The warehouse lead at a bicycle parts distributor wants a simple screen that shows his staff what is on the shelves. The company employs no developers, so the request has never gone anywhere.

The Millentic connector for Claude is meant to let users build internal apps without a development team. The method is description: the warehouse lead tells Claude what he needs, and Claude builds it as a Millentic Interface, which is Millentic's name for such an internal app.

A stock overview for the warehouse is one of three examples given in Millentic's Claude marketplace listing. The other two are an order follow-up tool and a supplier portal. Among the connector's tools is `create_interface`. The distributor needs a Millentic account to use the connector.